In Tel Aviv (`il-central-1`), the UAE (`me-central-1`), and Cape Town (`af-south-1`), the Messages API on Claude in Amazon Bedrock has a single endpoint type, Global, which routes dynamically across all available regions. Europe has more choice. Paris (`eu-west-3`), London (`eu-west-2`), Ireland (`eu-west-1`), Spain (`eu-south-2`), Milan (`eu-south-1`), Stockholm (`eu-north-1`), Zurich (`eu-central-2`), and Frankfurt (`eu-central-1`) each support Global and also geography-level routing through the EU endpoint type.